# A conversation about which tools Claude should call from code

Two engineers are planning a file assistant on the Claude API with `claude-opus-5-6`. They intend to use programmatic tool calling, which requires code execution tool version `code_execution_20260120` or later and lets Claude's code call tools from a container.

**Ines:** We have four tools. Which ones get a code execution version in `allowed_callers`, the list that says who may call a tool?

**Tomas:** The three reading tools, because they depend on each other. A script can ask for the size and then choose:

```python
path = "/tmp/example.txt"
file_info = json.loads(await get_file_info({"path": path}))
if file_info["size"] < 10000:
    content = await read_full_file({"path": path})
else:
    content = await read_file_summary({"path": path})
```

The same freedom covers loops. Code that searches for a first success can `break` and skip the other checks.

**Ines:** Could I guarantee that the script starts with `get_file_info` by naming it in `tool_choice`?

**Tomas:** No. `tool_choice` can't force a programmatic call to a particular tool. If the tool you name has no `"direct"` entry in `allowed_callers`, you get an HTTP 400 `invalid_request_error`.

**Ines:** How would I clear that error?

**Tomas:** Add `"direct"` to the tool's callers, or stop naming it in `tool_choice` so that Claude reaches it from code.

**Ines:** The fourth tool, `create_folders`, describes a folder that contains folders, using a `$ref` back to its own schema.

**Tomas:** That cycle rules out programmatic calling for that tool as written, but direct calling accepts it. Omit `allowed_callers` there, or write `["direct"]`.

**Ines:** Does one direct-only tool affect the rest?

**Tomas:** The three readers can still be called from code in the very same request.